The bug is patched, deployed, and verified, yet some users of a genealogy research assistant still can't continue their chats. The faulty code had rewritten earlier messages to standardize surname spellings before each Claude API call.

Those chats return a 400 `invalid_request_error` saying that a `thinking` block (the model's earlier reasoning) "is bound to a different conversation." The patch stops new edits, but the old edit is still in the stored history, and resending the same history fails the same way.

New and existing conversations need different treatment. For new ones, keep the history append-only: add turns at the end and leave earlier ones untouched, so a spelling correction arrives as a fresh message. For damaged ones, either strip the named block and all later `thinking` and `redacted_thinking` blocks, or set `thinking.block_binding.prefix_mismatch_behavior` to `"drop_block"` with the `thinking-binding-controls-2026-08-01` beta header, and keep that choice on later requests.